**Claude batch results can arrive out of order**

Submit two requests to the Message Batches API as `my-first-request` and `my-second-request`, and the result for the second one may come back before the first. Result order is not tied to input order, so pairing by position can attach an answer to the wrong request. The dependable link between a result and the request that produced it is the `custom_id` field.